Counting the models that can use task budgets (a beta, advisory token total for an agentic loop in the Messages API) gives a clear ranking. Microsoft Foundry (hosted on Azure) has six and Claude Platform on AWS has 11. Both Claude Models on Google Cloud offerings and Microsoft Foundry (hosted on Anthropic) have 14. The widest coverage, 15 models, belongs to the one platform that also includes Claude Mythos Preview, which is the Claude API.